Chat and Cowork unified, the Team plan setting for the unified Claude experience, has one prerequisite setting: Cloud code execution and file creation must be on for the organization, because longer tasks run remotely. Neither Cowork nor Cowork in the cloud has to be on. Organizations that use zero data retention (ZDR) can't get the unified experience yet.